Someone who only needs to read cost-code spend in Claude Enterprise doesn't have to be an Owner: a custom role with Analytics view and Billing view access opens Organization settings > Spend > Usage > Spend by tag, as do the Primary Owner and Owner roles. Defining the codes is a separate permission. Besides Primary Owners and Owners, a custom role can create project tags and manage their values if it has Owner access or has Tags set to "Can manage." API key creation is narrower still and belongs to the Primary Owner.